Yuki, a law firm associate, has used templates that tell her to send issues up to a company's general counsel, a role that doesn't exist where she works. She wants a privacy tool whose handoffs match her workplace.

The `cold-start-interview` skill of the privacy-legal plugin, part of Anthropic's claude-for-legal GitHub repository, asks for the user's practice setting. The options are solo or small firm (no hierarchy), midsize or large firm, in-house, government/legal aid/clinic, or a practice that fits none of these.

The answer feeds the escalation matrix, the table of who an issue goes to, that every skill in the plugin uses. It also reshapes some questions about authority over DPAs (data processing agreements). The skill records the answer as `**Practice setting:**` in the `## Who we are` section of the practice profile, the configuration file the other skills read.